**`BetaFallbackState` used with a different fallback list**

`BetaFallbackState` tells the Claude SDKs' client-side refusal fallback middleware (beta) which fallback entry requests should start at. It does this with an index, and the index is a position in the fallback list. The state therefore depends on the list it was used with: pair it with a shorter list and an error is raised. Keep this in mind when one state is passed to two clients whose lists differ in length.